**Q: Browsing anthropics/knowledge-work-plugins on GitHub, I found a file called `reference/capture.md` under the small business plugin's `build-agent` skill. What's it for?**

That file, titled "Capturing the Task", is a reference guide inside the `build-agent` skill of Anthropic's Small Business plugin. It tells Claude how to learn a business owner's task thoroughly enough to build it into a skill, meaning a reusable workflow the plugin can run. The stated goal is "a complete picture without an interrogation." The guide gives a practical reason for keeping the process light: owners abandon it halfway through if it feels like filling in a form. Its advice covers what to extract from a conversation, which questions to ask, how many to ask before drafting, and when to decline to build anything.